Tool definitions and MCP server configuration are missing from every session transcript that Anthropic's Compliance API returns, whether the session was local (on a user's machine) or remote (in the cloud). Local session transcripts have two further omissions. Their `text` blocks carry no citation metadata, and the system prompt is not provided. In place of a local session's system prompt, the transcript contains a marker message.